A credit controller at a wholesale wine merchant spends much of her week going through customer invoices and the payments received against them. She wants to know whether an assistant connected to the company's books has operations for listing these records.

The Pennylane connector for Claude includes eight "list" tools among its 24:

```
list_accounts
list_customer_invoices
list_customer_payments
list_customers
list_ledger_entry_lines
list_products
list_supplier_invoices
list_supplier_payments
```

By their names, list_customers, list_customer_invoices and list_customer_payments match her work most closely. A colleague in payables would look to list_supplier_invoices and list_supplier_payments. The remaining three are named for accounts, ledger entry lines and products. All of this access is read-only, requires a paid Pennylane plan (Essentiel and above), and is limited to data the signed-in user can already see in Pennylane.